**Q: On Claude Opus 4.5, does setting effort replace the thinking token budget?**

No, the two work side by side. Claude Opus 4.5 is the only extended-thinking-only model that supports effort, and on it you use both controls. First choose the effort level that fits the task (`output_config.effort` in the Messages API), which governs how much work goes into the whole response. Then set `budget_tokens`, the thinking token budget, according to how much reasoning depth the task needs.

Before investing in tuning, note the model's status. Claude Opus 4.5 is deprecated on Anthropic-operated platforms, and Anthropic's model deprecations page gives the retirement date and the recommended replacement. Partner-operated platforms set their own retirement schedules.